The Principal Investigator (PI) is defined in Section 10.5 guidance of the clinical-trial-protocol skill, part of Anthropic's anthropics/healthcare repository. The PI conducts the study per protocol and answers for regulatory compliance (21 CFR 50, 56, 312/812, ICH-GCP), institutional review board (IRB) submissions and approvals, informed consent, participant safety, data accuracy, staff supervision and training, and accountability for study supplies. The PI stays available for FDA inspections and reports protocol deviations. Serious adverse events (SAEs) go to the sponsor within 24 hours and to the IRB per its timeline.